**Setting a permission rule for one tool on an in-process MCP server (TypeScript Agent SDK)**

An application that runs its own MCP server in-process may want one particular tool to require approval, or to be blocked. The TypeScript Agent SDK handles this with a `tools` list on the server's `McpSdkServerConfigWithInstance` object, where every item identifies a tool and gives its permission policy. Those items have the type `McpServerToolPolicy`. Two minimum versions apply together: Agent SDK v0.3.301 and Claude Code v2.1.301.

```typescript
const records = createSdkMcpServer({ name: "records", tools: [deleteRecord] });
const recordsWithPolicy = {
  ...records,
  tools: [{ name: "delete_record", permission_policy: "always_ask" as const }]
};
```

`deleteRecord` is a tool definition created with `tool()`.